**Tool runner and thread helper with Resumable Messages**

The tool runner and the thread helper are Claude SDK helpers, for tool use and for message threads. With Resumable Messages, the beta feature (header `resumption-2026-10-08`) that continues a paused turn with a token, their behavior depends on automatic resuming.

Without automatic resuming, a tool runner stops at `max_tokens` or at the server timeout. There are two ways to resume on the thread helper: create a new tool runner on the thread, or send a request with no messages. In both cases the helper sends the token.

With automatic resuming, the tool runner and the thread helper resume the turn themselves.